Six moments in a session have a hook attached in one Salesforce plugin for Claude Code. Three concern tool calls: before a call (`PreToolUse`), after a call (`PostToolUse`) and after a failed call (`PostToolUseFailure`). Two mark the session's start and end (`SessionStart`, `SessionEnd`), and one fires once Claude has finished responding (`Stop`). The marketplace listing showing this set of hooks is that of Salesforce Development.